Someone who needs an outside firm for a project can look for one from within Claude. Finding agencies, getting quotes from them, and hiring a trusted company are the three steps named by a Claude marketplace listing devoted to discovering business-to-business (B2B) service providers. That listing belongs to Clutch.co, and it describes Clutch as bringing this kind of provider discovery into Claude.